Finding batch-eligible Claude traffic takes answers to three questions. Which requests are batched already? Where does usage spike on a schedule? Which responses can arrive late without anyone minding? The first is answered by grouping usage data on `service_tier`, and the second by narrowing `time_bucket_width`. The last has to be put to whoever owns the application. This segmentation is required because a profile grouped only by model hides the split between waiting and non-waiting traffic.